A technical lead at a small software company is choosing a model provider for a developer tool that has to work in several places: a chat window, the terminal, an autonomous agent and pull request reviews. She wants to know whether anyone runs Claude across that many surfaces for a very large audience.

Anthropic's Code with Claude session page on building with Claude at GitHub scale gives one example. According to that page, GitHub's Copilot team ships Claude to millions of developers across four surfaces: chat, CLI (the command-line interface), coding agent and code review. The page also says the Copilot team has become one of the most demanding users of the Claude Platform. Those four surfaces match her list, and the session has a recording she can watch to hear how the team works at that scale.